**Example federation rule: `azure-inference-worker`**

A federation rule in Anthropic's Workload Identity Federation links tokens from a registered issuer to a service account. This one serves an Azure Kubernetes Service (AKS) workload using Entra Workload Identity with v2.0 tokens. It matches the Claude API audience's client ID, the managed identity's object ID and the tenant ID, and it specifies the `workspace:developer` scope with a 600-second Anthropic access token.

```json
{
  "name": "azure-inference-worker",
  "issuer_id": "fdis_...",
  "match": {
    "audience": "<APP_ID>",
    "claims": {
      "oid": "9f8e7d6c-1a2b-3c4d-5e6f-...",
      "tid": "<TENANT_ID>"
    }
  },
  "target": {
    "type": "service_account",
    "service_account_id": "svac_..."
  },
  "workspace_id": "wrkspc_...",
  "oauth_scope": "workspace:developer",
  "token_lifetime_seconds": 600
}
```